Web accessibility audits in one agency's tool should be thorough from the first message, across conversations with dozens of turns. The developer needs a schedule for telling Claude so.

Anthropic's orchestration mode example for the Claude API (Python SDK, `claude-opus-5-6`) has one. Its mode tells the model to delegate substantive work to parallel subagents, and `ModeAgent(model, mode_on=True)` begins with it enabled. The opening user turn is therefore followed by `MODE_ENTER`, the full mode text, as a mid-conversation system message. Afterwards only a one-line refresher goes out:

```python
elif self._turns_since_reminder >= TURNS_BETWEEN_REFRESHERS:
    self._turns_since_reminder = 0
    due.append({"role": "system", "content": MODE_REFRESH})
```

The counter rises by one per user turn and returns to zero with each reminder. Check model and platform support for mid-conversation system messages, and expect delegation to multiply token usage.